**Do folders I attached to an imported project survive a merge?**

A folder you attached to an imported project in Claude Desktop on third-party (3P) follows the project when that project is folded into an existing one with the same name, provided the folder is not inside the **Projects** folder within your Claude files folder. Location therefore decides whether an attached folder comes along. The action that performs this move, and removes the duplicate project afterward, is **Merge into existing**.